A systems administrator runs Claude Desktop on 3P (third-party deployments) with Microsoft Foundry, where she expected experimental headers to be suppressed. After updating the app and offering Claude Sonnet 5.5, she finds a new value in the `anthropic-beta` header and wonders whether something was misconfigured.

Nothing is wrong. It is the per-turn control header value, `per-turn-control-2026-07-01`. In Claude Desktop 19.28495.1 or later, sessions on newer models such as Claude Sonnet 5.5 send it unless `toolSearchEnabled` is `false`. This holds on most gateway deployments and also on deployments where MCP tool search, the on-demand loading of MCP tool schemas, is off by default. Microsoft Foundry belongs to that second group.

So tool search being off by default does not stop the value. Her gateway or provider should accept it; otherwise, setting `toolSearchEnabled` to `false` explicitly stops sessions from sending it.